**`ZoomVideoSDKResolution` options**

The `ZoomVideoSDKResolution_*` values name the video resolutions in the Zoom Video SDK. The Windows concept page of the partner-built Zoom plugin in Anthropic's knowledge-work-plugins repository lists `ZoomVideoSDKResolution_90P` as 160x90, `ZoomVideoSDKResolution_180P` as 320x180, `ZoomVideoSDKResolution_360P` as 640x360, `ZoomVideoSDKResolution_720P` as 1280x720 and `ZoomVideoSDKResolution_1080P` as 1920x1080. A sixth value, `ZoomVideoSDKResolution_Auto`, lets the SDK choose, and the plugin marks it as recommended.

```cpp
canvas->subscribeWithView(
    hwnd,
    ZoomVideoSDKVideoAspect_PanAndScan,
    ZoomVideoSDKResolution_Auto
);
```